A contractor named Tomás rewrote a hotel chain's working shell command in his own HTTP client. Now every request comes back `404`, including the plain request to list bundles, and the response has no error code.

For the Claude Tag API (beta, Claude Enterprise plans), a `404` with no code points to two things to check: the IDs in the request and the `anthropic-beta` header. Without that header, every endpoint returns `404`. Tomás's list request contains no ID, so the header is the likely cause. A bundle is the package of credentials and domain entries that Claude uses in Slack channels, and this request lists them with the header in place:

```bash
curl \
  "https://api.anthropic.com/v1/organizations/claude_tag/bundles" \
  -H "x-api-key: $ANTHROPIC_API_KEY" \
  -H "anthropic-version: 2026-10-21" \
  -H "anthropic-beta: experimental-claude-tag-2026-10-21"
```

If a request that names one bundle or credential still fails with the header present, he should check its IDs.